**I'm writing a provisioning script that sets up a few thousand agents and environments in Claude Managed Agents. How fast can it go?**

Keep it within 300 requests per minute. That is the rate limit on Claude Managed Agents create endpoints, such as the ones that create agents, sessions, and environments. At that rate, 3,000 create calls take about ten minutes. The limit is set per organization, so account for any other create calls your organization makes while the script runs. It is separate from the Messages API rate limits, so your ordinary Messages API traffic doesn't reduce it. Spread the calls evenly, because the Claude API can enforce a per-minute rate over shorter intervals, and short bursts can trigger rate limit errors.